**Is there a surcharge for the security edition?**

A startup that defends factory control networks prototyped its analyst assistant with Claude Fable 5 in mind. Now the founders want the model Anthropic offers for defensive cybersecurity work, and they have padded the budget on the assumption that a specialist offering costs extra and has different limits.

The padding can come out. Claude Mythos 5 is the same model as Claude Fable 5, with the same specifications and the same pricing. Claude Mythos 5 lists $10 per million input tokens, $50 per million output tokens, a 1M-token context window and 128K max output, and those figures match Claude Fable 5.

What sets Claude Mythos 5 apart is who may use it. Only organizations verified through Anthropic's verification programs, the Cyber Verification Program among them, can call `claude-mythos-5`. The founders should put the application into the project plan in place of the extra budget line.